Autonomous agents are now able to act across systems, decide without manual human review, and run at scale. According to a webinar description from Anthropic and Google Cloud, that leaves security and IT teams with a pair of problems: enforcing the limits of what an agent may do, and tracing and auditing the actions it really took. The webinar that sets out to answer both in production is "Claude on Google Cloud: Monitoring and Securing Agents at Scale."